A private warning in writing is what community leaders send when someone in the Claude Code Action community uses inappropriate language or behaves in another way deemed unprofessional or unwelcome. The message makes clear what the violation was and why the behavior was inappropriate, and a public apology may also be asked for. In the Code of Conduct of Anthropic's anthropics/claude-code-action repository, this response is the first of four levels and is called Correction.